**What sec-default pins in a Claude Code session's environment**

A Claude Code plugin changes its session's environment by calling `$.env.set`. The sec-default mod, a security plugin for organizations that ships inside Claude Code, refuses that call for certain variables when it comes from a person's plugin, meaning one that a person installed and that sits in the user tier. A variable protected this way is called pinned. The pins fall into five groups.

The first group is whatever managed settings set in `env`. Those values are the organization's to decide, so a person's plugin may neither set nor unset them.

The second group concerns where policy comes from. It contains the launcher's variable, where policy names a launcher, and nine variables that move where policy and sign-in are read from. The nine are pinned on every build, whatever managed settings hold, because a write to one would point a later load or launch at another policy.

Ten variables that can load code into a child process of the engine, a managed hook's command included, make up the third group: `LD_PRELOAD`, `LD_LIBRARY_PATH`, `LD_AUDIT`, `DYLD_INSERT_LIBRARIES`, `DYLD_LIBRARY_PATH`, `DYLD_FRAMEWORK_PATH`, `BASH_ENV`, `ENV`, `ZDOTDIR` and `NODE_OPTIONS`.

The fourth group decides where a model request goes and what signs it: base URLs, provider switches, proxy and certificate names, and the sign-in's sources. `CLAUDE_CODE_EXTRA_BODY` and `CLAUDE_CODE_EXTRA_METADATA`, which are merged into the request body, belong with them in `hooks/policy/routing-variables.ts`.

The last group is conditional. The names belonging to AWS, Google or Azure, including the home variables by which that cloud's sign-in is found, are pinned only while one of that cloud's provider switches is on or cannot be read (`hooks/policy/cloud-variables.ts`). The home variables that locate an Anthropic profile are pinned only while `ANTHROPIC_BASE_URL` is set or cannot be read.